Priya runs cloud access for a logistics company. A developer on her team wants to define an AI agent in Terraform and asks where the AWS permissions go for sessions that start without naming a role.

With the Anthropic Terraform provider, which is in public beta, the `anthropic_beta_bedrock_agent` resource describes a Managed Agents agent on Amazon Bedrock. Its `execution_identity` block holds the IAM role that a session can take when its create-session request names none. Inside that block, the nested `aws_role` attribute is required, and the role itself is given in `role_arn`, a string of at most 2048 characters holding the IAM role's ARN:

```terraform
execution_identity = {
  aws_role = { role_arn = "arn:aws:iam::123456789012:role/my-agent-runner" }
}
```

The schema marks `role_arn` as optional, but Priya fills it in, because Amazon Bedrock answers a create-agent request with no role, or an empty one, with a 400 error.